**Greeting users by name after a Claude login**

*I want a "Welcome, Dana" banner. Doesn't the `email` scope include the person's name? Most of my code is Python.*

It doesn't. In Sign in with Claude, scopes say what your app asks for, and `openid email` covers the user's identity and email address. The name needs a third scope, `profile`. In the Python dictionary of query parameters for the authorization URL, change the scope entry to:

```python
"scope": "openid email profile",
```

`profile` is added to the other two, so you keep the identity and email address as well. With these scopes, the approval page doesn't ask the user for an organization. The feature is in beta, so parameters can change.